**Q: `--continue` vs `--resume` in the Claude Code CLI. Same thing?**

They differ in whether you get a choice. `claude --continue` reopens the most recent session in the current directory. `claude --resume` with no argument opens the session picker, where you select the session you want.

```bash
claude --continue   # most recent session in this directory
claude --resume     # session picker
```

A session here is a saved conversation tied to a project directory. Use `--continue` when you want to carry on with whatever you last did in the folder you're in, and use `--resume` when the conversation you want is a different one.